# How to run a whole competition through the math-olympiad skill

These steps follow the math-olympiad skill in Anthropic's anthropics/claude-plugins-official repository, for a set such as all 6 problems from one competition.

1. **Give each problem its own solver workflow.** Launch the workflows in parallel. Avoid putting all the problems in one agent's context, because every problem needs a separate thinking budget and a separate fresh-context verifier.

2. **Label every call.** When batching in one Workflow, set `opts.label` on each `agent()` call so that it includes the problem ID. Unlabeled, 36 results return with nothing tying them to a problem. The label matters and the ordering does not.

```
label: "P3:solver:2"
```

3. **Launch 8-12 attempt agents in parallel for a problem.** Each one loops internally through solve, self-improve, self-verify and correct. Its loop ends after two clean self-verifications, after 5 rounds, or when the approach is fundamentally wrong. Retry once any agent that fails or times out.

4. **Use the skill's solver prompt verbatim.** The skill says the Agent tool cannot enforce tool restriction, so subagents hold the full tool set and only the prompt restrains them. The prompt opens with this paragraph:

```
NO COMPUTATION. Do not use Bash, Python, WebSearch, Read, Write, or any tool that runs code or fetches data. Numerical verification is not a proof step. "I computed n=1..10 and the pattern holds" is not a proof.
```

A second paragraph, equally required, exempts a StructuredOutput or similar return-mechanism call.

5. **Verify per problem, then compile once.** When all workflows have returned, run adversarial verification on each problem. In the single PDF, a passing problem gets its proof, and an abstaining one gets "No confident solution" with partial notes.